The ops container in Anthropic's openshell-policy quickstart runs as root. It is the container that hosts the OpenShell CLI, the prover, `ant` and agentpolicy beside a Dockerized NVIDIA OpenShell gateway, and `scripts/ops` runs commands in it. Running as root is refused by this setting:

```yaml
protect_signers: true
```

The container is meant for a laptop, not for production.